The step and the starting amount are the two model-specific values behind a Claude API ramp limit, which caps the growth of an organization's token usage. The step is how far usage can go above the recent per-minute peak each minute, and the starting amount is the floor of the limit. Both vary by model and can change. The ramp limit error message usually states the current ramp limit, the step, and the organization's rate limit.